The Claude Code desktop app offers a conversational way to retry an action that auto mode blocked. Auto mode is the permission mode in which a classifier reviews tool calls and stops those it judges irreversible, destructive, or aimed outside your environment. In the desktop app, write your next message so that it names the action and its specifics, and Claude can attempt it again. This works in addition to allowing the action from the `Blocked by auto mode` prompt.